**Self-test: name the IAM action on Claude Platform on AWS**

Each request below targets a Claude Managed Agents route whose method or path suggests the wrong action. All actions belong to the `aws-external-anthropic` namespace.

**1. `DELETE /v1/sessions/{id}/resources/{id}`**
`UpdateSession`. `DeleteSession` is for deleting the session itself. Removing one of its resources counts as an update, as do `POST /v1/sessions/{id}/resources`, `POST /v1/sessions/{id}/resources/{id}` and `POST /v1/sessions/{id}/events`.

**2. `POST /v1/sessions/{id}/threads/{id}/archive`**
Again `UpdateSession`, although the path ends in `archive`. `ArchiveSession` will not authorize it. CloudTrail logs these session writes as Data events.

**3. `GET /v1/environments/{id}/work/poll`**
`ProcessEnvironmentWork`, in spite of the `GET` method. `GetEnvironment` is the wrong answer. The correct action also covers `POST /v1/environments/{id}/work/{work_id}` and its `/ack`, `/heartbeat` and `/stop` routes.

**4. `POST /v1/vaults/{id}/credentials`**
`UpdateVault`. A new credential is a change to an existing vault, so `CreateVault` does not apply. Updating, archiving and deleting a credential fall under `UpdateVault` too.

**5. `GET /v1/vaults/{id}/credentials`**
`GetVault`, even though the request returns a list. Fetching one credential by ID uses the same action.

**6. `GET /v1/memory_stores/{id}/memory_versions`**
`GetMemoryStore`. It authorizes listing and fetching both memories and memory versions, while `ListMemoryStores` lists the stores themselves.

**7. `POST /v1/memory_stores/{id}/memory_versions/{id}/redact`**
`UpdateMemoryStore`, the action that also creates, updates and deletes individual memories. A principal needs no `DeleteMemoryStore` grant to call `DELETE /v1/memory_stores/{id}/memories/{id}`.